"Restrict verified-domain connectors to your enterprise," a Claude Enterprise setting, works by checking the email domain of the account being connected. That check depends on the connected service sharing the account's identity during the connection process. When the identity is shared, Claude confirms the domain and blocks Claude accounts outside the organization from using a verified-domain address. When it isn't, the restriction can't be evaluated and the connection is allowed. This happens in a small number of cases even on supported connectors, for example with some Canva Education (.edu) accounts.